The `ide` server is the built-in MCP server that Claude Code connects to in a running VS Code or JetBrains IDE. It is one of several built-in servers that skip the `allowedMcpServers` check, so it loads with no allowlist entry. Claude in Chrome has the same exemption in terminal sessions. These two are examples, and only some built-in servers are exempt. The step they skip is the allowlist check, the last of the three that Claude Code runs before loading a server.